**How wide is the blast radius of revoking one CA on a Claude Enterprise MCP tunnel?**

*I assumed it would cut off only the install I'm worried about.*

It reaches every install that still uses that certificate authority (CA), and it takes effect at once: requests on those installs fail immediately. Keep added hosts in mind, because an added host uses its first host's CA and is affected along with it.

The failures continue until one of two things happens. Either you replace the CA, or an Owner adds the revoked one again. The second route is closed whenever the CA's key could be exposed, since such a CA must never be added again. In that situation, replacement is the only fix.